**`git commit --amend` under the Claude Code auto mode classifier**

`git commit --amend` is blocked by default in Claude Code's auto mode, where a classifier model reviews actions for you, if the commit at HEAD was not created in the current session. From Claude Code v2.1.198, the block also covers a commit at HEAD that has already been pushed. One form passes: a message-only reword, which means `--amend -m` with nothing newly staged, applied to a commit that Claude created during this session.